Counting Activity Feed entries gives no reliable total of plugin archive downloads made with the Claude Enterprise Plugins API. Archives of organization-owned plugins leave no entry, and a member-owned plugin's files are delivered even if the Compliance API feed logs nothing. Where an entry does appear, possibly once per repeated download, it carries IDs without names for the owning member, version, plugin, marketplace and key, the last as `api_actor`. The event is called `claude_plugin_archive_accessed`.